# Prompt review: a delay email drafted with Claude

**Submitted prompt:** "Write an email about the project delay"

**Author's complaint:** Claude's draft was generic and ran long.

**Comment 1: missing context.** The prompt names no recipient, no history and no constraints. A generic reply usually means Claude lacked context about the situation, and details about audience, role or constraints fix it. Suggested rewrite:

> Write an email to our enterprise client explaining that the software integration will be delayed by two weeks. They've been patient so far but this is the second delay. Keep it professional but apologetic.

**Comment 2: no stated length.** Without one, Claude guesses. Add "Keep this under 100 words" for a short email. The same rule applies to other tasks: ask for "a two-paragraph summary," or say "I need a comprehensive analysis—length isn't a concern" when you want depth.

**Comment 3: the author stopped after one attempt.** An opening prompt seldom yields a perfect result. It starts a conversation, so read Claude's draft, sort out what works from what doesn't, and ask for changes.

**Comment 4: make the follow-up specific.** The author proposed replying "Make it shorter." That is fine, but feedback such as "Cut the first two paragraphs and make the conclusion more action-oriented" is better because it says exactly what to change.

**Comment 5: know when to restart.** Should the exchange go off track, opening a new chat with a clearer prompt is sometimes faster than trying to redirect the old one. The rewrite in comment 1 would serve as that clearer prompt.